**When a key-policy problem surfaces on Claude Platform on AWS**

A problem in the key policy of a customer-managed encryption key comes back as an error on the request that attaches the key to a Workspace, for organizations on Claude Platform on AWS. The reason is timing: that platform validates the key against the Workspace during attachment. The field through which the key is attached is `external_key_id`, documented with the Anthropic Terraform provider's `anthropic_workspace` data source.